**`BlockMs` limits in the work poller**

`BlockMs` in Go (Python: `block_ms`; TypeScript: `blockMs`) sets how many milliseconds one poll waits for work in a self-hosted Claude Managed Agents (beta) environment. Valid numbers run from 1 through 999, and the default is the top of that range, 999. The work poller, the SDK helper that claims sessions from the queue, polls again automatically after each return. For a non-blocking check, pass `param.Null[int64]()` in Go, `None` in Python or `null` in TypeScript.